**I manage a sales team. Does Grain offer Claude anything for deals or coaching, or is it all transcripts?**

It offers both. Among the tools on the Claude marketplace listing for Grain, which captures and transcribes meetings, three concern deals: `list_all_deals`, `list_open_deals` and `fetch_deal`. All deals and open deals therefore have separate listing tools. Two more concern coaching: `list_coaching_feedback` and `fetch_meeting_coaching_feedback`. These five tools appear in the same list as Grain's meeting tools, such as `fetch_meeting_transcript` and `fetch_meeting_notes`, so transcripts are only part of what Grain makes available to Claude.